Turning a website URL, an offer, or a brand kit into paid ads and ad copy is the job of a Claude marketplace plugin that comes with 12 ad creation skills. Any one of those three inputs can serve as the basis for the ads. The plugin's name is Ads Creation & Copy - Automations.app, and its listing sits at claude.com/marketplace/plugins/ads-creation-copy-automations-app.